**Live dashboard of Cowork activity: does the Compliance API push events to me?**

*I want a wall display that updates as people work. Someone pointed me at the session endpoints, but I can't see how to subscribe.*

The Compliance API session endpoints are built for a different job. They let you fetch per-session transcripts that Anthropic has retained, after the activity has taken place. Streaming is what OpenTelemetry (OTEL) does: Cowork's OpenTelemetry logging and Claude Code monitoring send telemetry event by event, as activity occurs, to infrastructure that you operate. The two sources overlap in what they cover, yet they answer separate needs. Feed the wall display from OTEL, and turn to the Compliance API when you want to read back a session later.